# Decision Guide: Which PreToolUse Guard Fits the Risk?

Anthropic's repository anthropics/claude-plugins-official contains the plugin-dev plugin (Plugin Development Toolkit). The file references/patterns.md in its hook-development skill, headed "Common Hook Patterns", gives proven starting points for Claude Code hooks. Besides test enforcement, context loading, notification logging, build verification and code quality checks, it has three guards against dangerous operations. All three are prompt-based hooks on the PreToolUse event. They differ in their matcher, the string naming the tools they target, and in the answer that the prompt requests.

**If the risk is a write to a sensitive location, choose Security Validation.** Its matcher is "Write|Edit". The prompt receives `$TOOL_INPUT.file_path` and checks three things: the path is outside /etc and system directories, it is not .env or credentials, and it has no '..' traversal. The requested reply is 'approve' or 'deny'.

**If the risk is a destructive shell command, choose Permission Confirmation.** It matches "Bash" and hands `$TOOL_INPUT.command` to the prompt. When the command contains 'rm', 'delete', 'drop' or other destructive operations, the prompt says to return 'ask' so that the user confirms; any other command gets 'approve'.

**If the risk is a deletion through an MCP (Model Context Protocol) tool, choose MCP Tool Monitoring.** Here the matcher is a pattern, "mcp__.*__delete.*". Three questions are posed about the deletion, and approval depends on its being safe:

```json
{
  "PreToolUse": [
    {
      "matcher": "mcp__.*__delete.*",
      "hooks": [
        {
          "type": "prompt",
          "prompt": "Deletion operation detected. Verify: Is this deletion intentional? Can it be undone? Are there backups? Return 'approve' only if safe."
        }
      ]
    }
  ]
}
```